A film festival's programming assistant will not open the submissions page. The developer has tried everything she can think of: the address is in the agent's standing instructions, the site is on the approved list, and a shell command even prints the link.

None of those count for the `web_fetch` tool in Claude Managed Agents (beta), which opens only URLs that appeared in the session through accepted sources. These places do not make a URL openable:

- the system prompt
- the agent's configuration, `allowed_domains` entries included
- Claude's own output
- output of `bash` or the other sandbox tools
- an MCP tool result
- a file attached to a user message

The fix is to send the full submissions URL as text in a user message. Keep the site in `allowed_domains`, because that list still limits where the tool may go.